Deshawn runs infrastructure for a chain of indoor farms and wants agents working on the harvest-planning code through a server that his company operates. He can't work out where to sign up.

What he is after is self-hosted Claude Managed Agents, and access comes by request: he contacts his Anthropic account team. If he belongs to a Claude Console organization that already has access, he signs in to the Claude Console at https://platform.claude.com and switches to that organization.

With access in place, a session can start with the harvest-planning repository cloned in its sandbox. His server relays the Git traffic and adds the access token along the way, and sessions can use only the Git hosts that he allows in the settings file.